**When the usual profile setup needs adjusting**

A screenplay-feedback service keeps one record per individual script reader at each studio. Its sister business sells access to the Claude API onward to smaller developers. Both want customers to pay from their own Claude organizations.

Both would use Linked billing, in beta on the Claude API, and both should pause before creating user profiles, the records in a developer's organization that stand for customers and tell Anthropic whom to bill. The ordinary pattern is one profile for each Claude organization that will link. Two cases change the profile that a developer creates. One is having a profile for each person, as the feedback service does. The other is reselling API access, as the sister business does. Anthropic gives separate instructions for each case, so each business should identify its case and follow those instructions before linking a customer.